**Q: I've got my Claude API key ready for the Cookbook's text-to-SQL walkthrough. That's the only credential, right?**

Not quite. The setup in the Claude Cookbook guide "Text to SQL with Claude" (published September 23, 2024) sets two API keys, both as environment variables. `ANTHROPIC_API_KEY` holds your Claude API key, and `VOYAGE_API_KEY` holds a key for Voyage, whose `voyageai` package is among the guide's installed dependencies. The Python notebook sets them through `os.environ`:

```python
import os

os.environ["ANTHROPIC_API_KEY"] = "YOUR_ANTHROPIC_API_KEY"
os.environ["VOYAGE_API_KEY"] = "YOUR_VOYAGE_API_KEY"
```

The strings on the right are placeholders, so replace each with your real key. The guide runs these lines before it initializes the Anthropic client.